**Q: The customer finally replied to our questions. Does Claude for Manufacturing's quoting chain jump straight to re-scoring the bid? And what about customers who never write back?**

In the `rfq-to-quote` skill, later answers re-enter at step 2, where the RFQ is extracted into the intake form, and not at step 5, the bid/no-bid score. The gaps register then shrinks, and step 5 re-scores.

An inquiry that gets no answer is marked stale. It is never cancelled and never declined. The stale clock starts when the estimator says the questions have been sent and `questions_sent_at` is recorded.